**I have a PDF on my laptop and I'm new to the Claude API. How do I get the file into a request from Python?**

Read the file as bytes and convert those bytes to a base64 string. Base64 is a text encoding of binary data, and the resulting string goes in the `data` field of the document's source.

```python
import base64

pdf_path = "data/Amazon-com-Inc-2023-Shareholder-Letter.pdf"
with open(pdf_path, "rb") as f:
    pdf_data = base64.b64encode(f.read()).decode()
```

The `"rb"` mode opens the file in binary, and `.decode()` turns the encoded bytes into a Python string. In the request, `pdf_data` is then used in a document block's source like this:

```python
"source": {"type": "base64", "media_type": "application/pdf", "data": pdf_data}
```